An insurance claims pipeline summarizes fire-investigation reports with Claude Fable 5.1 and saves exactly one result per claim. The engineer wants refused reports tried on another model, but fears having to match up two replies for a single claim.

With server-side fallback, one request still yields one response. The caller adds `fallbacks` and the beta header `server-side-fallback-2026-07-01`; if a safety classifier refuses, the Claude API runs the retry on another model and returns a single response. The one-result-per-claim design can stay.

That response can still be a refusal. Under `"fallbacks": "default"`, if the selected model also declines, its refusal is the response. A refusal in an excluded category is returned with no further models tried. The field also covers only its own request, not model calls that the pipeline's tools make. Server-side fallback is in beta on the Claude API and Claude Models on Google Cloud (Anthropic managed).